A principal drafting a staff handbook needs to explain what follows when a student types something worrying into a classroom AI tool. Who hears about it, and what does the child see?

On MagicSchool, the K-12 AI platform, a flag leads to two things, according to Senior Product Manager Keanon O'Keefe's Q&A with Anthropic. First, the teacher receives an in-app alert, while email notification is controlled by site or district admins. Second, MagicSchool's Claude-powered student AI tools, which are separate from the moderation layer, respond directly to the student. That response may include relevant resources or recommendations as appropriate. Beyond those two steps, the process varies by district, because each district is governed by its own policies and protocols. The principal therefore has to take the rest of the handbook page from the district's own rules.